Subtracting one portfolio's volatility from another's is not an accepted way to express how risky the first is compared with the second. Claude is instead directed to use the active-risk figure a connected platform reports for the two portfolios together, for instance their tracking error. The instruction belongs to the "Reading platform analytics" rules in Claude for Financial Advisors, Anthropic's plugin of advisor workflows for Claude Cowork, and is part of its broader rule to quote platform figures rather than recompute them.